**When `#compact_before_next_turn` takes effect**

`#compact_before_next_turn`, on the Anthropic Ruby SDK's beta tool runner with the `compact-2026-09-04` beta, only schedules a compaction. The current turn finishes first, including any tool calls, and a turn paused with `pause_turn` is resumed and completed. The runner then requests a summary, replaces its messages with the compaction response the API returns, and carries on. If the API returns no summary, the runner prints a warning and keeps the messages as they are.